A Message Threads thread in the Claude API has a finite life. Two separate limits apply to it: certain things end a thread, and rules govern how long a thread lasts. Replay is also part of how threads work. A developer adopting Message Threads therefore plans for three aspects of thread behavior, namely replay, the conditions that end a thread, and its duration, rather than assuming that a thread stays usable forever.